An entry such as `5.33% ($81.21)` pairs a percentage difference with its dollar amount, and `846,492.356 ($17,562.21)` does the same for a token quantity. Both use the pattern `($X,XXX.XX)`: parentheses, thousands separated by commas, and exactly two decimals. If no fiat figure is available, nothing is printed, not even empty parentheses. This is how the `tres-asset-balance-validation` skill in the TRES Finance plugin for Claude Code presents fiat values when it reports TRES balances against DeBank.